An admissions counsellor at a language school has a parent to ring, a campus visit to reschedule and two unanswered messages, and she also wants to see how her day adds up. The school runs enrolment in Supersei, a sales CRM, where each prospective family is a lead. Through the Supersei CRM connector, Claude can place a call from her CRM number and log the outcome, and it can book or move meetings. It can send a WhatsApp message or email to a lead and reply in the shared inbox. It also reads reports, forecasts and her own numbers for the day. She asks for each in plain language. The connector's listing says single sends and bookings show the exact text or slot first.